**Redacting a memory version in the Claude API beta**

To redact a specific memory version with the Claude API beta, take the path that retrieves the version, add `/redact` to the end, and use POST in place of GET. The version is addressed under its memory store, through the `memory_versions` segment.

```
POST /anthropic/v1/memory_stores/{memory_store_id}/memory_versions/{memory_version_id}/redact
```

Anthropic's beta reference titles this endpoint Redact a Memory Version.